**Q: We're on Claude Enterprise and I can't work out where custom roles get set up. Is it Owner-only?**

Custom roles are managed at Organization settings > Roles, and they are available to organizations on the Claude Enterprise plan. A custom role is a set of permissions that decides which features a member can use.

Being an Owner isn't the only way in. Three kinds of people can manage custom roles: Owners, Primary Owners, and members whose own custom role has the Identity & Access permission set to "Can manage." If you fall outside those groups, ask an Owner to make the change or to give you a custom role with Identity & Access at "Can manage."